**Bundled MCP server not inspected (Claude plugin directory)**

**Bundled MCP server not inspected** is the title that Claude plugin directory validation gives when a plugin declares an MCP server as a `.mcpb` or `.dxt` bundle. The plugin is held for a reviewer. If the bundle is fetched from a URL, the result is a block. The fix is to declare each server with `url`, or with `command` and `args`:

```json
{
  "mcpServers": {
    "my-server": {
      "command": "node",
      "args": ["${CLAUDE_PLUGIN_ROOT}/server.js"]
    }
  }
}
```